Whether a cell holds an input, a formula or a cross-sheet link can be read from its font color. Hardcoded values such as assumptions, historical data, shares and the stock price use blue (RGB 0,0,255); formulas and calculations use black (RGB 0,0,0); references to another sheet use green (RGB 0,128,0). Fill color does a separate job, showing whether the cell is in a header, data or output area. These font rules come from the `xlsx` skill and are mandatory in dcf-model, the discounted cash flow skill in Anthropic's anthropics/financial-services repository.